**`request blocked: federated connections work only in agent sessions`**

In Claude Tag, an HTTP 403 with a reason starting `request blocked: federated connections work only in agent sessions` means the request came from a personal session, such as a direct message with `@Claude`. The wording `request blocked: this credential only works in channel sessions, not personal ones` means the same thing. Agent sessions are those where Claude acts under the organization's agent identity, such as a Slack channel. To resolve the error, use the connection from a channel where it applies.